Knitting patterns mix written rows with stitch charts, and the developer of a pattern helper wants each retrieved pattern to reach Claude as one citable bundle with its chart picture inside.

The Messages API doesn't allow that bundle. A `search_result` block, which gives Claude a passage to cite along with its source and title, supports only text in its `content` array. Images and other media are not supported there. The developer sends the written instructions as text blocks:

```json
{
  "type": "search_result",
  "source": "https://patterns.example.com/cable-scarf",
  "title": "Cable Scarf Pattern",
  "content": [{ "type": "text", "text": "Row 5: cross the cable to the left." }],
  "citations": { "enabled": true }
}
```

The chart can still go in the request. In a user message, an image block may sit beside the search result as a separate block. Inside a `tool_result` it may not, because a tool result containing a `search_result` must contain only `search_result` blocks.